Anthropic's article "Preparing your security program for AI-accelerated offense" tells organizations to apply the same security expectations to their vendors that they apply to themselves. In practice, the advice lands on third-party risk management, the process an organization uses to assess its suppliers. Anthropic says that process should put two questions to each supplier: how the supplier is itself preparing for accelerated exploit timelines, and whether it is scanning its own code. The recommendation is part of Anthropic's broader advice on preparing for a much higher volume of vulnerability reports.